**Migration checklist for Claude vision code**

*Moving off the Claude API to either Bedrock or Google-managed Claude. Our image blocks use `"type": "url"` and `"type": "file"`. What changes?*

Both source types must become `"type": "base64"`. Amazon Bedrock, Amazon Bedrock (bedrock-runtime) and Claude Models on Google Cloud (Google managed) accept only base64 image sources, so each block takes this shape in Python, where `image_data` is the encoded string:

```python
{
    "type": "image",
    "source": {
        "type": "base64",
        "media_type": "image/png",
        "data": image_data,
    },
}
```

Review sizes as well. All three platforms allow a smaller request size, and the two Bedrock platforms limit each image to 5 MB, measured base64-encoded. Because base64 images are embedded in the request body, they add to the size of the request.